**Inspecting grades alongside outputs**

Inspecting grades alongside outputs means running an eval's grader on a handful of cases from a Claude-powered app and reading each score next to the output that earned it. The grader is whatever assigns the score, often by applying a rubric of written criteria. This inspection exists because a rubric can look sensible in the abstract and still reward the wrong thing. Looking at what the grader actually does is the only way to catch that problem.